**`anthropic = "0.0.9"`**

The dependency line `anthropic = "0.0.9"` keeps a Rust project on the community-built `anthropic` SDK, which covers crate versions 0.0.9 and below:

```toml
anthropic = "0.0.9"
```

That SDK is now archived, but it remains usable this way. It is separate from the Anthropic SDK for Rust, which begins at version 0.1.0 of the same crate, is maintained by Anthropic and has a different API.